**We run our own Claude Managed Agents server, and the hosted guide calls environment variable credentials unsupported with self-hosted sandboxes. Does that sentence apply to us?**

It doesn't. That statement is about the hosted service, and a server you run yourself is a different case. Your server accepts environment variable credentials, which let an agent's commands call a service while the sandbox holds only a placeholder, provided that the egress gateway is turned on. The gateway, `cma-egress`, ships in the release archive and is off by default, so enable it first. Then create the credential the way the "Add a credential" guide shows. Expect extra validation: your server adds rules of its own, such as requiring `networking` of type `limited`, and refuses a request that breaks one with a `400` error naming the field.